**"Same API" means lift and shift, right?**

*My manager read that a self-hosted Claude Managed Agents server has the same API as the hosted service, so she scheduled our migration as a two-variable config change. Is that realistic?*

The two variables, base URL and API key, get your client connected. They don't guarantee that every feature behaves as it did. Some features need a server setting first: web tools must be turned on, and MCP server hosts must be on an allowlist. Some hosted examples need an edit, such as the address in cURL commands. Other features differ outright: outcomes and the prebuilt skills aren't available on a self-hosted server. List the features your application uses, and check each one against the documented differences from the hosted service before you move it.